When a team plans how to trace its Claude API usage, two questions come up early: how content is handled, and how tokens get counted. Claude Platform addresses both within its OpenTelemetry support. Content handling falls under content modes, which are subject to limits, while token numbers follow a defined set of token counting rules.